**Q: I've made two Bedrock knowledge bases, one for billing articles and one for product manuals. How do I tell the Claude Customer Support Agent about them, and will it accept more than one?**

It accepts several. In the Claude Customer Support Agent quickstart (anthropics/claude-quickstarts), open `ChatArea.tsx` and edit the `knowledgeBases` array, which has the type `KnowledgeBase[]`:

```typescript
const knowledgeBases: KnowledgeBase[] = [
  { id: "your-knowledge-base-id", name: "Your KB Name" },
  // Add more knowledge bases as needed
];
```

Each entry pairs an `id`, the Amazon Bedrock knowledge base ID, with a `name`. Add one object for billing and another for manuals. The application uses the listed knowledge bases for context retrieval during conversations.